# Annotated Python: a polling loop with a real deadline for Managed Agents events

A batch job reads events from a Claude Managed Agents session over raw HTTP and must stop after ten minutes. In the sketch, `fetch_events`, `id_of` and `handle` are the job's own helpers, and `fetch_events` calls `GET /v1/sessions/{id}/events`.

```python
import time

deadline = time.monotonic() + 600
seen = set()

while True:
    if time.monotonic() >= deadline:
        raise TimeoutError("deadline passed")
    for event in fetch_events(session_id):
        if id_of(event) in seen:
            continue
        seen.add(id_of(event))
        handle(event)
    time.sleep(2)
```

**Why the loop keeps the clock.** Neither `requests` `timeout=(c, r)` nor `httpx.Timeout(n)` caps total time. They are per-chunk read timeouts, and each arriving byte resets them, so a connection that trickles data can block indefinitely. A hard wall-clock limit has to be tracked with `time.monotonic()` at loop level, with an explicit exit.

**Why IDs are remembered.** The `seen` set stops an event from being handled twice. The same deduplication is required with the server-sent events stream, `GET /v1/sessions/{id}/events/stream`, which is the primary way to get agent output in real time and has no replay. On every connect and reconnect, a streaming client opens the stream first, then fetches the event list, removes duplicates by event ID and proceeds.

**When to skip raw HTTP.** The SDK offers `sessions.events.stream()` for live output and `sessions.events.list()` for the event list. Both are preferred over hand-rolled requests, so the raw version suits only a job that has a reason to avoid the SDK.